**Near-miss review: a Safety Case export at a platform reselling Enterprise Frontier Safeguards**

*An illustrative scenario.*

**What happened.** A platform serves several companies with Enterprise Frontier Safeguards (EFS) and holds the bucket for one of them, Customer A. An analyst polled for Safety Cases with Customer A's user profile ID in the `user_profile_id` query parameter, received one case, and prepared to forward it whole. A colleague stopped the handoff.

**First gap: the case wasn't Customer A's alone.** Naming one customer's user profile doesn't stop a Safety Case from listing messages that belong to other customers. The platform must reduce the case to the messages it sent with that customer's user profile before the customer sees it. The colleague looked up each message ID in the platform's own log of message IDs and found several owned by Customer B. That log has a second job as well: when an Access Transparency record has no `user_profile_id`, its `resource_details.id` is matched against the same log.

**Second gap: the filtered poll was treated as complete.** The `user_profile_id` filter can miss a Safety Case. The team listed again without the parameter and matched `transcripts[].user_profile_id` against Customer A's ID, which is the way to check.

**What went right.** The review sat with the correct team. When the platform holds a customer's bucket, the platform's team reviews the Safety Cases. Had Customer A held its own bucket, it would have reviewed its own cases, and the platform could not have responded to them. The platform is the customer's contact for Safety Cases in either arrangement, and the EFS FAQ doesn't cover a company that gets EFS through a platform.

**Actions.** Exports now pass through the message ID lookup, and each filtered poll is checked against an unfiltered list.